**Q: Quick check from someone tracing the file flow: claim extraction in Clinical Trial Forecast works on the report body without the appendices, correct?**

Correct. The report input to the claim-extraction step of Anthropic's Clinical Trial Forecast skill is the whole of `report/claims_source.md`, and that file is the forecast report up to its first Appendix heading. The prompt states the input this way:

```
REPORT: the whole of report/claims_source.md (the report up to its first Appendix heading).
```

Claude reads that file in full when it extracts the headline claims for checking. Material from the first Appendix heading onward is outside the input.